Five principles guide the design of Anthropic's AI instruction: "AI education should increase human agency," "Mindsets matter," "Safe and effective AI use extends far beyond the interactions someone has with AI," "Learning takes effort," and "Once you learn to use AI, it can supercharge your learning on any topic." Anthropic published them on August 20, 2026 as the learning design principles it adheres to in Claude Academy.